Quick write, the beta feature of Claude Desktop for dictating into other apps, cleans up what a user says by default. Because of this cleanup, a speaker can correct themselves while talking. The behavior is controlled by a setting named Clean up dictation, and a user who turns it off gets their exact words.